A junior designer at a museum has been told to "find out what visitors think of the website." He knows of only one way to do that, a questionnaire, and he wonders what else exists and how long each option takes.

The user-research skill in Anthropic's Design plugin (knowledge-work-plugins repository) lists six research methods, each with its best use, sample size and time:

| Method | Best for | Sample size | Time |
|---|---|---|---|
| User interviews | Deep understanding of needs and motivations | 5-8 | 2-4 weeks |
| Usability testing | Evaluating a specific design or flow | 5-8 | 1-2 weeks |
| Surveys | Quantifying attitudes and preferences | 100+ | 1-2 weeks |
| Card sorting | Information architecture decisions | 15-30 | 1 week |
| Diary studies | Understanding behavior over time | 10-15 | 2-8 weeks |
| A/B testing | Comparing specific design choices | Statistical significance | 1-4 weeks |

He starts from his question, finds the matching use, and reads off the participants and time that it needs.